Waiting on Anthropic's decision about its own company doesn't hold up all the work for a Claude Platform vendor preparing to refer customers for zero data retention (ZDR). Its admin may accept the Platform Zero Data Retention terms in the meantime, minding the warning to separate traffic beforehand. Anthropic's approval is still mandatory, and a vendor without it has to apply. What Anthropic approves the company for, and what the vendor has no obligation to set up afterwards, is Enterprise Frontier Safeguards.